**Q: Our managed settings have a Foundry key plus `ANTHROPIC_FOUNDRY_BASE_URL`. After developers sign in to our Enterprise Admin Console organization, every Foundry request in Claude Code gets refused. How do we fix it?**

When the console's provider is Microsoft Foundry, a sign-in overrides the base URL in the computer's managed settings, and Claude Code then refuses each Foundry request. This applies whether the key is `ANTHROPIC_FOUNDRY_API_KEY` or `ANTHROPIC_FOUNDRY_AUTH_TOKEN`. You have two options:

1. Replace `ANTHROPIC_FOUNDRY_BASE_URL` with `ANTHROPIC_FOUNDRY_RESOURCE`, set to the resource on your **Connection** page. Don't keep both variables, because Foundry requests then fail.
2. Leave the address in the managed settings, and enter the same address in **Azure AI Foundry base URL** on the **Connection** page. Set no custom request headers in either place.